# Review Notes: Naming a Third-Party MCP Extension

A team at the company that owns `example.com` is drafting its own Model Context Protocol (MCP) extension and has proposed three candidate identifiers:

```
my-extension
io.modelcontextprotocol/my-extension
com.example/my-extension-beta
```

**Candidate 1, `my-extension`: rejected.** An MCP extension identifier has the shape `{vendor-prefix}/{extension-name}`, and the prefix is mandatory. Identifiers obey the same rules as MCP `_meta` keys and must be unique. A well-formed one looks like `io.modelcontextprotocol/oauth-client-credentials`.

**Candidate 2, `io.modelcontextprotocol/my-extension`: rejected.** The shape is right, but `io.modelcontextprotocol` is the vendor prefix of official MCP extensions, and this one is third-party. The recommended prefix for an outside author is a reversed domain name that the author owns, the convention familiar from Java package names. Its purpose is to avoid collisions with other vendors. For `example.com`, the prefix is `com.example/`.

**Candidate 3, `com.example/my-extension-beta`: change requested.** The prefix is correct. The trouble is the `-beta` suffix, which writes a lifecycle stage into the name. In the MCP extension lifecycle, an extension is Experimental, Beta or Stable, and its identifier does not change when its stage changes. A name that ends in `-beta` would therefore become misleading once the extension left Beta. Dropping the suffix gives a name that remains accurate at any stage.

**Approved identifier:**

```
com.example/my-extension
```

It carries the required prefix, builds that prefix from a domain the company owns, and says nothing about maturity.